# Two ways to mask content in the Zoom Cobrowse SDK, compared

Privacy masking is the Zoom Cobrowse SDK feature that hides sensitive information from agents. The Cobrowse SDK features reference in the partner-built Zoom plugin, part of Anthropic's knowledge-work-plugins repository, presents two methods for it. They differ in where the developer writes the instruction.

| | Data attribute | CSS selectors |
|---|---|---|
| Written in | The HTML markup | The JavaScript constructor options |
| Form | `data-cobrowse-mask="true"` | `masking: { selectors: [ ... ] }` |
| Target | The element that carries the attribute | Content matched by the listed selectors |

**The attribute method.** The developer adds `data-cobrowse-mask="true"` to each element that is to be hidden. The reference demonstrates this on a text input serving as an SSN field, on a password input and on a `div`, so its examples include both form fields and a block of content:

```html
<!-- Add data attribute to sensitive fields -->
<input type="text" data-cobrowse-mask="true" placeholder="SSN" />
<input type="password" data-cobrowse-mask="true" />
<div data-cobrowse-mask="true">Sensitive content</div>
```

**The selector method.** Here the developer hands an array of selectors to the `ZoomCobrowse` constructor under the `masking` option:

```javascript
const cobrowse = new ZoomCobrowse({
  sdkKey: SDK_KEY,
  token: token,
  masking: {
    selectors: [
      '.sensitive-data',
      '#credit-card-field',
      '[data-private]'
    ]
  }
});
```

Each entry in this example is a different kind of selector. The string `.sensitive-data` selects by class, `#credit-card-field` selects by ID, and `[data-private]` selects by attribute. With the first method the masking instructions are spread through the markup, one element at a time, and with the second they are collected in a single list.